**Comparing the Tool Groups of the LinkSquares Plugin for Claude**

The LinkSquares plugin on the Claude marketplace provides 14 tools, which are the named operations that it adds to Claude. Its listing presents them as one alphabetical list, running from `create_agreement` to `update_form_field`. Sorting them by the subject in each name gives the groups below.

| Subject | Tools | Count |
|---|---|---|
| Legal requests | `list_legal_requests`, `show_legal_request`, `legal_request_action`, `legal_request_comment` | 4 |
| Search and documents | `search_documents_public`, `search_results_public`, `get_full_document_text` | 3 |
| Agreements | `create_agreement`, `download_agreement` | 2 |
| Contract templates | `list_contract_templates`, `start_contract_template` | 2 |
| File uploads | `list_uploaded_files`, `render_file_upload_widget` | 2 |
| Form fields | `update_form_field` | 1 |

Legal requests form the largest group, with four of the 14 tools. Search and documents come second with three: two names start with `search_` and end in `_public`, and the third is `get_full_document_text`.

Three groups are pairs. Agreements have a tool named for creating and a tool named for downloading. Contract templates have one named for listing and one named for starting. File uploads have one named for listing uploaded files and one named for rendering an upload widget. The remaining tool, `update_form_field`, is the only one whose name begins with `update_`.

Reading across the groups, three names share the `list_` prefix: `list_contract_templates`, `list_legal_requests` and `list_uploaded_files`. Each belongs to a different subject, namely templates, legal requests and uploads.